# How to start a chart with `/claim-chart`

The `/claim-chart` skill belongs to the litigation-legal plugin in Anthropic's claude-for-legal GitHub repository. It tells Claude to work through several checks before mapping any element, and you can prepare for each one.

**Get the matter into the log.** The skill describes its conflicts gate as unbypassable. Claude is instructed to look for the matter's slug in this file:

```
~/.claude/plugins/config/claude-for-legal/litigation-legal/matters/_log.yaml
```

A missing slug means Claude is to refuse and send you to `/litigation-legal:matter-intake`. Intake is the step that runs the conflicts check and writes the log row.

**Configure your practice profile.** Claude is told to read `~/.claude/plugins/config/claude-for-legal/litigation-legal/CLAUDE.md` for your role, work-product header, decision posture, document storage and case-theory scaffolding. The active matter's `matter.md` supplies claims, defenses, side, jurisdiction, phase and theory.

**If the profile is unfinished, pick a path.** When `CLAUDE.md` still holds `[PLACEHOLDER]` markers, you get two choices. You can run `/litigation-legal:cold-start-interview`, which takes about 2 minutes. You can instead say "provisional", and the chart is built on generic defaults: US jurisdiction, middle risk appetite, lawyer role and no practice-level playbook. The reviewer note and every row then carry a `[PROVISIONAL]` tag.

**Know which chart you want.** The skill has Claude ask this question at the top. A patent claim chart maps claim limitations element by element, for patent contentions, inter partes review (IPR) petitions or responses, and freedom-to-operate (FTO) charts. A civil element chart maps the elements of a cause of action or affirmative defense against the evidence, for complaint plausibility checks, discovery planning, summary judgment motion prep and order-of-proof outlines.